A startup founder must show investors a working AI assistant soon. Her cousin, an architect at a large insurer, is planning an AI program that will run for years. Both ask how ambitious their first build should be.

For time-to-market pressure like the founder's, Anthropic's "Building Effective AI Agents" guide recommends starting with single agents and planning an evolution path. It says a single agent can be deployed in weeks, while multi-agent systems take months to get right.

For a long-term, multi-year strategic initiative like the cousin's, the guide advises designing for modular evolution. That means building the first single agent with interfaces that support adding more agents later, and keeping user experiences consistent while building the capability for backend architectural changes as requirements grow. Both of them begin with one agent, and the cousin designs those interfaces from the beginning.